**The `us` and `global` prefixes across Claude models on Bedrock**

`us` is the one inference profile prefix that Anthropic's table lists for all 20 Claude models on Amazon Bedrock's `bedrock-runtime` endpoint. `global` comes one short of that: 19 models take it. The exception is the deprecated Claude Opus 4.1, whose base ID `anthropic.claude-opus-4-1-20250805-v1:0` is listed with `us` and nothing else, giving `us.anthropic.claude-opus-4-1-20250805-v1:0`. A prefix sets where AWS routes the request, and AWS can add prefixes to a model later.